**How can my script tell that a monthly report from a tenant usage key is complete? And are the numbers final then?**

Compare `data_refreshed_at` with the `ending_at` you sent. In an Analytics API response to a Claude for Government tenant usage key (beta), `data_refreshed_at` is a midnight UTC, or `null` when no day in the range can be read yet. Once it is at or after your `ending_at`, every day in the range is included. For a range ending `2026-11-01T00:00:00Z`, a value of `2026-11-07T00:00:00Z` means all days are there.

Complete doesn't mean final, though. A day's figures can still rise after that point, so keep a copy of the figures that you report.